One of Leila's testers pastes a very long manuscript into her editing assistant, and the chat hits its size limit before any summary exists. She needs to know what the code should do then.

The Claude Cookbook recipe "Session memory compaction" (Anthropic Python SDK, `claude-sonnet-4-6`) covers this in the `compact()` method of `InstantCompactingChatSession`. Normally a background thread has already built the session memory, the summary that replaces old messages. If it is missing, two safety steps run (status prints omitted):

```python
if self.session_memory is None:
    if self._update_thread is not None and self._update_thread.is_alive():
        self._update_thread.join(timeout=30.0)
    if self.session_memory is None:
        self.session_memory = self._create_session_memory(self.messages)
        self.last_summarized_index = len(self.messages)
```

First, `compact()` waits up to 30 seconds for a running background thread. If memory is still absent, it calls `_create_session_memory`, which requests a summary from Claude, synchronously and marks all current messages as summarized. That compaction is not instant: Leila's user waits for the call to finish.